# Troubleshooting: Claude Code doesn't open the Cloud gateway sign-in

These entries cover Claude Code clients that should sign in to a Claude apps gateway, the self-hosted service that authenticates developers through a corporate identity provider.

**`/login` shows "Contact your IT administrator".** The managed settings contain `forceLoginMethod` but lack `forceLoginGatewayUrl`. Add the URL. The developer can't work around it from the terminal login picker, which lists no gateway option.

**The keys are in the gateway's configuration, yet new machines never see them.** Settings in the gateway's `managed.policies[].cli` block are delivered only to clients with an existing connection. Move `forceLoginMethod` and `forceLoginGatewayUrl` into the managed settings file that you push to machines.

**A developer set the keys personally and nothing happened.** Check three things:

- The file must be `~/.claude/settings.json`. The same keys in a project's `.claude/settings.json` or `.claude/settings.local.json` aren't read.
- Claude Code must be v2.1.295 or later.
- The machine must have no managed settings. A managed settings file, macOS plist, Windows HKLM policy or policy helper causes Claude Code to ignore the gateway in user settings.

A correct user settings file looks like this:

```json
{
  "forceLoginMethod": "gateway",
  "forceLoginGatewayUrl": "https://claude-gateway.internal.example.com"
}
```

**A message says administrator policy requires a Cloud gateway sign-in.** The managed file with the login keys has reached the machine and this developer hasn't completed the sign-in. Run `/login` and finish it.

**A colleague works without ever signing in to the gateway.** That is expected if they select a cloud provider through an environment variable such as `CLAUDE_CODE_USE_BEDROCK`, because the gateway sign-in isn't required of them.